By habit, a site reliability engineer at a music streaming company creates Google Cloud Storage buckets that span more than one region. Now she is asked to provide a bucket that Anthropic will write Claude inference data to, and she reaches for her usual template.

That template won't work for External Storage, the Claude API's beta feature for registering a bucket in the organization's own cloud account. When `provider_config.type` is `"gcp"`, the `region` must be one of the single regions that the setup guide lists, such as `us-east5`. Dual-regions and multi-regions aren't supported.

She should create the bucket in a listed single region and send that region to `POST /v1/organizations/external_storage` with the header `anthropic-beta: efs-2026-10-01`:

```json
{
  "provider_config": {
    "type": "gcp",
    "bucket_name": "soundbay-claude-data",
    "project_number": "123456789012",
    "region": "us-east5"
  }
}
```